Before acting on a financial analysis or a suggested action produced through Claude with a linked Mercury account, users are asked to review the output. The stated reason is that responses and suggested actions generated by AI can vary and come with no guarantee. This request is part of the disclosure on the Claude marketplace listing for the Mercury plugin.